Thinking blocks, the content blocks that carry Claude's reasoning in the Claude API, persist through a tool loop. A tool loop is one assistant turn even when it takes several requests, and the thinking from its earlier requests stays in the context for the later ones. This holds on every model. If Claude thinks before calling a `get_weather` tool, that thinking is still in the context when the application sends back the tool result.